**Q: I'm new to account work, and my manager keeps mentioning the D&B Hoovers connector in Claude. What would I actually use it for day to day?**

The Claude marketplace listing for D&B Hoovers, a connector that brings D&B commercial intelligence into Claude, names seven uses. You can research accounts and identify the decision makers at them. You can analyze buying signals and map corporate hierarchies. The connector is also meant for uncovering industry and competitor insights and for monitoring business changes. The last use on the list is preparing for customer conversations. Before a first call with an account, for example, you might draw on several of these: research the company, find its decision makers and map its corporate hierarchy.